**I run a lot of sessions in the Claude Desktop Code tab. Can I just tell Claude to pull one up beside the current one, and does opening it have side effects?**

Yes, from a local session on Claude Desktop v8.23656.0 or later. Claude can show another local or SSH session in split view, the side-by-side layout. Type something like:

```text
Open auth-fix in split view
```

You may see an approval card first, depending on the session and the permission mode. There is one side effect to know about. Any work that resumes when you open a session yourself also resumes when Claude opens it, for example a turn that was interrupted by quitting Desktop. That work runs in the opened session's permission mode.